**Serving and pinning Plugin versions in the Claude Plugins API**

An organization-owned Plugin can have several stored versions, and one of them is the served version, the one that members receive. The Update Plugin endpoint, `POST /v1/organizations/plugins/{plugin_id}`, selects which stored version holds that role. It works only with versions that already exist and never creates a new one.

The caller names a version in the body parameter `served_version_id`, and the outcome depends on where that version stands relative to the one being served:

- An earlier version rolls the Plugin back.
- A later version, stored but not yet served, starts being served.
- The version already served stays in place, so members see no change.

All three cases have the same side effect: the served version becomes pinned. Once it is pinned, uploads made through the Plugins API are still stored, but they stop changing what members receive. A version that comes from claude.ai might still change what is served, so the pin does not guarantee that the served version never moves. There is currently no way to remove a pin, either through the API or in claude.ai. A successful call answers with HTTP 200 and the Plugin object, whose fields include `served_version_id`, `served_version_pinned` and `latest_version_id`.

Only Claude Enterprise organizations have the Plugins API. Claude Platform (Claude Console) organizations cannot use it, and neither can organizations that have HIPAA readiness enabled.